**`headersHelperTtlSec` and `headersHelperRefreshBufferSec`**

These two integer fields of a `managedMcpServers` entry in Claude Desktop on 3P control the timing of the `headersHelper` script, which prints the auth header. `headersHelperTtlSec` is how long, in seconds, the helper's headers are reused before it runs again; it defaults to 300. `headersHelperRefreshBufferSec` makes the helper re-run mid-session that many seconds before the TTL expires; it defaults to 60. Keep the buffer larger than the helper's typical runtime.

```json
"headersHelperTtlSec": 300,
"headersHelperRefreshBufferSec": 60
```